The frontier-hard replay traces the model × effort walk, a Claude cost search over cells (tier and effort pairings), through a measured migration. The entry cell, the highest cost-plausible new-generation tier at low effort, fails the quality floor. The same tier's medium cell passes by one point, inside the noise bar, so it gets a second run before promotion to incumbent (best passing cell). Next the walk steps down to the mid tier's low cell. A fail there would send it right to the mid tier's medium cell, which failed badly in the real program, and the walk stops.